**Q: We're on Enterprise. I want only certain employees using Claude in Slack. What do I switch on, and what will each person need afterward?**

Turn on **Restrict to roles with Claude Tag access**, which is the Enterprise label for the Claude Tag access toggle. An Owner finds it at **Claude's access > Channels > Slack**, on the **Advanced** tab under **Access**.

With it on, each person needs two things to use Claude: a connected Claude account in your organization, and a role that grants the **Claude Tag in Slack** capability. An account alone isn't enough if the person's role lacks that capability. With the toggle off, which is the default, anyone in the connected Slack workspace can use Claude, even without a Claude account.